**Does a catalog of 500 tools confuse Claude, or is it just expensive?**

In Anthropic's test it was only expensive. On an earlier Claude model, an issue-triage agent ran with its own two tools plus real definitions from public MCP servers, up to 502 tools in total.

With all definitions loaded, the cost of a run climbed from $0.55 to $1.02 at 502 tools, following the schema tokens sent on each request. With the extras marked `defer_loading` behind tool search, which loads definitions on demand, the cost held at about $0.56 for every catalog size.

Accuracy fell in the same range under both setups, and that model never called a wrong tool. At that scale, the unused definitions hurt the bill and left correctness alone.